Sam's feature branch has fallen far behind the main line, and he is tempted to ask the AI helper on his pull request to bring it up to date by rewriting its history on top of the latest changes.

Claude Code Action is not set up for that request. Its documentation says Claude is instructed not to merge branches, rebase, or perform other git operations beyond pushing commits. The wording matters: this limit is described as an instruction given to Claude. On Sam's open pull request, Claude can still implement simple to moderate code changes and push the resulting commits directly to the existing branch. The rebase, like any merge between branches, is work for Sam to do himself.